An administrator connecting Claude Desktop on 3P (third-party) to Vertex AI can point the app at a service-account JSON file or let it fall back to Application Default Credentials. The fallback happens when no file path is configured. To use a service account file, the administrator writes its full path, as a string, into the managed-configuration key shown in the app as "GCP credentials file path". That key has existed since Claude Desktop version 1.2581.0, and its name is `inferenceVertexCredentialsFile`.